Someone in Rafael's game-dev chat posted a link to a git repository containing a Claude Code plugin. He has no catalog name, only the address, and wants the plugin installed.

On Claude Code v2.1.337 or later, he can type the address directly into an interactive terminal session:

```text
/plugin install https://example.com/repo.git
```

When he types `/plugin install <git address>`, Claude Code installs the repository's plugin at user scope. If the repository holds several plugins, it lists their names instead of installing.

Had Rafael cloned the repository and passed the folder's path, he would have seen `Marketplace "<name>" not found`, because this form takes a git address and not a path. The alias `i` works in place of `install`.